# Code review questions for a Zoom Custom UI app on Windows

These questions check a Zoom Meeting SDK app against the Custom UI video rendering example in the partner-built Zoom plugin of anthropics/knowledge-work-plugins. In such an app, a Custom UI manager creates a video container and a share render inside the app's own window.

**Are the Custom UI headers included?** The example requires four under `customized_ui/`:

- `zoom_customized_ui.h` is needed for `CreateCustomizedUIMgr()`.
- `customized_ui_mgr.h` covers `ICustomizedUIMgr` and `ICustomizedUIMgrEvent`.
- `customized_video_container.h` covers `ICustomizedVideoContainer` and video elements.
- `customized_share_render.h` covers `ICustomizedShareRender`.

Its list also contains `windows.h`, `cstdint`, `zoom_sdk.h` and `meeting_service_interface.h`.

**When is the Custom UI created?** The right moment is the CONNECTING meeting status. The example advises against IN_MEETING, because the SDK needs a ready video container before rendering starts.

**Does the share render begin hidden?** In the example, the `ICustomizedShareRender` for screen sharing comes from `pCustomUIMgr->CreateShareRender(&pShareRender, hMyWindow, rc)`, where `pCustomUIMgr` is the manager, `hMyWindow` is the app window and `rc` is its client rectangle. It then gets a listener through `SetEvent` and a `Hide()` call that keeps it out of view until a participant shares.

**Does a window resize reach the container?** Each change in window size should be matched by a `Resize()` call on the video container. Otherwise, the example says, the D3D surface won't match the window.

**Is teardown in the right order?** The example treats destroy order as significant. Video elements go first, the video container follows, and the Custom UI manager is destroyed after both.